**When Asana added AI agents, did it build them a separate context layer?**

It did not. Anthropic's article "Agents you can coach: how Asana builds human-agent teams with Claude" reports that when Asana started building AI agents, it decided against adding new context structures for AI. The agents would instead operate inside the Work Graph, Asana's existing model that links tasks, projects, goals, and conversations with their owners, contributors, and dependencies. Within that model, agents would have defined roles, be assigned tasks, read and write messages, and show up in activity feeds next to human collaborators. Asana also planned additional safeguards around what the agents can access and share.